An incognito chat in Claude is closed by clicking the "x" in the upper right corner once the conversation is finished. Closing is final. These temporary conversations aren't saved to chat history, and a closed one cannot be reopened, even when it was closed by accident. Any important information should be saved before the session ends.